**Pre-launch checklist: is this Claude Managed Agents session really finished?**

Before shipping code that marks Claude Managed Agents sessions complete, or archives and deletes them on a user's request, confirm each item below.

- [ ] **Completion depends on `stop_reason`.** A `session.status_idle` event can appear mid-task: in the gap between parallel tool executions, during a wait for `user.tool_confirmation`, or during a wait for `user.custom_tool_result`. Code that declares the job done on the first idle stops early. It must read the event's `stop_reason.type`, and it must not treat `requires_action` as completion.

- [ ] **A budget pause has an owner.** A session that reaches its spend cap idles with `budget_reached`. It is paused rather than terminated, and sending it a message or any other event does not restart it. The product needs a rule for what follows: raise or otherwise change the session's `budget`, remove it, or count the session as done.

- [ ] **Cleanup waits for the queryable status.** The stream announces idle slightly before `sessions.retrieve()` reflects it, so the code polls until the status is no longer `running`.

- [ ] **`idle` is not read as permission to clean up.** A workflow run that is still open on the session can make `sessions.archive()` or `sessions.delete()` return a 400 even when the retrieved status is `idle`. The status poll cannot rule this out.

- [ ] **Open runs are settled deliberately.** An archive that succeeds while a workflow run is open ends that run. Ahead of either call, the code asks the agent to stop its runs, or it holds off until every run has ended.